Before launch, the tester of a tabletop board-game rulebook generator asks which bad inputs to simulate. Claude streams each rulebook into a `store_rules` tool, and the text shows up on screen while it is being written.

That live delivery comes from `eager_input_streaming: true` on a user-defined tool in a streamed Claude API request. The client joins the `input_json_delta` fragments into the accumulated `partial_json`, which the API has not validated. Two failures are possible, and each deserves a test case:

- **Cut-off input.** The response reaches `max_tokens` in the middle of a parameter, so the rulebook ends partway through.
- **Invalid JSON.** The model emits malformed JSON, for example a quote left unescaped inside a string.

For the first, the client reads `stop_reason` and runs the tool only on `tool_use`. For the second, it validates the parsed input against the tool's schema before running anything.